**Is there a Claude plugin for making those interactive myiDecide presentations, or do I have to put them together some other way?**

There is one. It is called myiDecide Builder, it is listed among the plugins in the Claude marketplace, and iDecide Interactive makes it. The plugin is meant for building and editing interactive myiDecide presentations directly in the myiDecide Builder, the tool whose name it shares. Its listing names five parts of a presentation that it handles: the script, bespoke slide design, stock video, narration and menu wiring. It applies both to creating a presentation and to changing one that already exists.